**Q: We're a Chronograph client. Am I right that we can link our portfolio data straight to Claude?**

You are. Chronograph launched an MCP (Model Context Protocol) server that lets its clients connect private capital portfolio data managed on Chronograph's platforms directly to Claude. Anthropic's case study says it is available as a Claude direct connector in the Claude Partners Directory. Through Claude, private equity professionals can analyze fund performance, underlying company metrics and exposure analytics across their complete private investment portfolio. Chronograph released the server after using Claude Enterprise to scale its own operations.